**Q: I'm new to Visium. I assumed each spot on the slide is a single cell, so I can just label it with one cell type. Is that right?**

That assumption is unsafe. Spatial transcriptomics technologies such as Visium capture gene expression at defined spatial locations, but many platforms have multi-cellular resolution, so one spot can hold expression from several cells.

Deconvolution addresses this by estimating how much of each cell type a spot contains. The scvi-tools skill in Anthropic's bio-research plugin uses DestVI for that job. DestVI is the scvi-tools deconvolution method based on variational inference, and it estimates cell type proportions at each spot using a single-cell reference. The output for a spot is therefore a set of proportions across the reference's cell types.